**Why a changed system prompt doesn't appear after resuming**

A resumed Claude Code conversation holds on to its original system prompt by default, which keeps the history behind the prompt it began with. An updated prompt reaches you only after that conversation is compacted or when you start a new one, apart from certain cases in which Claude Code rebuilds the prompt for every request. Two triggers are deferred in this way: upgrading Claude Code, and supplying different `--append-system-prompt` text on the resume.